# Questions about host AWS profiles in Claude Desktop SSH remote sessions

**What can an SSH session on Amazon Bedrock do with the host?**
The Claude Code engine can sign in to Amazon Bedrock with an AWS profile on the SSH host, and users can resume Claude Code sessions that are saved there.

**Which versions and systems support the host's profile?**
The host must run Linux or macOS, and Claude Desktop must be version 7.37095.0 or later.

**Does it work with Claude Platform on AWS?**
Yes, in Claude Desktop 20.12914.0 or later. The host setup is the same, but the profile gets the permissions for Claude Platform on AWS in place of those for Amazon Bedrock.

**What if the deployment uses in-app AWS sign-in?**
With in-app sign-in through IAM Identity Center, on either provider, users sign in on the host instead.

**Is the device's AWS profile still used?**
It is. The connection test, session titles, and tasks go through the profile on the device rather than the one on the host.

**Can Claude see or change the AWS files on the host?**
Claude can read them. Claude Code blocks some writes: file-editing tools can't touch anything under the files' folder, although the folders above it aren't covered, and where the sandbox runs, sandboxed shell commands can't write to the `config` and `credentials` files. A session that can write to their folder, for example one opened in the home directory, shouldn't count on the sandbox protection. The block is a check inside Claude Code and not a file permission, so other programs that run as the user can still change the files.